**Which methods break on a dict `output_format` in anthropic 1.x?**

I'm auditing a large Python codebase and want to know where to search. I thought only `beta.messages.create()` was affected.

**Answer:** The change in the `anthropic` Python SDK 1.x reaches further, and it takes two forms.

The `output_format` parameter is gone entirely from `beta.messages.create()`, `beta.messages.count_tokens()` and batch params.

A second group keeps the parameter but refuses dicts. The `messages.stream()`, `messages.count_tokens()` and `beta.messages.stream()` helpers accepted a dict on 0.x and raise `TypeError` for one on 1.x.

In either group, a schema dict such as `{"type": "json_schema", ...}` is rewritten as `output_config={"format": {...}}`, merged into any `output_config` the call already has.